A developer on a credit research team is building an AI tool and asks how it could reach ratings and company information in the place where the work happens.

Moody's described its approach in a statement on Anthropic's Claude for financial services page. Its GenAI-ready data offerings enrich Moody's data through a semantic layer and deliver it through two channels: Model Context Protocol (MCP) servers and Smart APIs. Moody's said its partnership with Anthropic makes its data estate, including ratings, research, and public and private company information, accessible directly where its customers are innovating. For the developer, that names the delivery routes to ask Moody's about, MCP servers and Smart APIs, and the kinds of data Moody's says they carry.